A puzzle designer blocks exactly one square in each row and each column of a board and wants the remaining space to hold the biggest possible tiles. He wonders whether his tidy, even layout of blocked squares is helping or hurting.

His setup matches a warning sign in the construction patterns of the math-olympiad skill (the file `known_constructions.md` in the GitHub repository anthropics/claude-plugins-official). Under its "spread vs cluster" pattern, the symmetric placement should be suspected when a problem asks to maximize the size of something, such as tiles, intervals or independent sets, subject to a one-per-row/one-per-column constraint. The symmetric placement makes the forbidden region, here his blocked squares, a contiguous band, and that leaves only thin slivers. Spreading the forbidden positions apart leaves fat windows instead. With both conditions present in his puzzle, a size to maximize and one block per row and column, a spread layout is the one to test.